**Q: We'd like to keep our internal Claude Code plugin marketplace on our own GitHub Enterprise Server rather than on github.com. Is that allowed, and is there a catch?**

It is supported. Claude Code works with plugin marketplaces hosted on a GitHub Enterprise Server (GHES) instance, as part of the GHES support offered on Team and Enterprise plans. The point to watch is authentication: credential requirements differ by surface, meaning they depend on where Claude is being used when it accesses the marketplace. Don't assume that the credentials sufficient for one surface are the ones another surface needs. Before rolling the marketplace out, check the credential requirements for each surface that your developers use.